Rendering one page to vision instead of a whole document is done by passing its number to the Read tool's `pages` parameter, as in pages: "37", with the number taken from the `=== [page N] ===` marker in the extracted text. The step is called for when a value was drawn from a single column of a multi-column table and is not restated anywhere else in the document; until checked against the original page, it should not count as ground truth. This instruction comes from the doc-extract skill in Anthropic's Claude for Healthcare plugin.